Storage is being planned for a prompt-tips newsletter at a brewery group that runs separate Claude Enterprise organizations for production and sales. The draft schema keeps one copy of each employee's saved Claude directions per organization. That duplicates data. The Compliance API's user preferences endpoint, `GET /v1/compliance/organizations/{org_uuid}/user_preferences` (in beta, Claude Enterprise organizations only), returns two account-level settings. `conversation_preferences` holds the **Instructions for Claude** text from claude.ai, and `cowork_global_instructions` holds the **Global instructions** text from Cowork. Because both belong to the person's account, an employee in both organizations gets identical text back from either query. The schema can use one row per `user.id` with two columns, one per setting. Requests need a Compliance Access Key with `read:compliance_user_data`.